**Which name identifies a review bot to Claude Code**

To have Claude read a review bot's comments while it follows your pull request, you need the identifier that your host uses. Azure DevOps accepts either a sign-in email address or an account ID. For Bitbucket Data Center, open the bot's profile and take the name from the end of its web address. With bitbucket.org, strip the spaces and punctuation from the display name, and note that a public repository requires the bot to be a default reviewer. That identifier goes after `/steward +`, which adds the bot to the Claude Code watch, unless the watch is a limited one.